**Q: I'm labeling coat hooks and I want those fat, rounded "puffy" letters for everyone's name. I don't know the proper term. Is that what the Bubble Letter Generator plugin for Claude is meant for?**

Yes, and "puffy letters" is one of the terms the plugin itself uses. The Bubble Letter Generator plugin includes a component named `bubble-letter-generator`. According to its description in the Claude marketplace, that component is for use when someone wants a name, a list of names, a few words or the alphabet in bubble letters, balloon letters, puffy letters or graffiti letters. Coat hooks appear among the uses that the description names, alongside a door sign, name tags and place cards. Your set of names fits the "list of names" input.